A utilization review nurse at a Medicare Advantage plan wants to know whether she must wait for the provider check to finish before the diagnosis codes and coverage policies get looked up. In the Prior Authorization Review skill from Anthropic's anthropics/healthcare GitHub repository, she does not. The first stage, Subskill 1 (Intake & Assessment), uses three MCP connectors, which are data services Claude calls as tools. The NPI connector verifies the provider, the ICD-10 connector validates diagnosis codes, and the CMS Coverage connector finds coverage policies. The subskill tells Claude to execute the NPI, ICD-10 and Coverage searches concurrently in Step 2, and to run MCP calls in parallel where possible. Its stated reason is brief: "Parallel MCP calls save time."